Amazon Bedrock (bedrock-runtime) is a supported platform for the Messages API, which lets an application prompt Claude models directly. Its support status is Available and its model coverage is all models. The entry named simply Amazon Bedrock has exactly that status and coverage too, so the bedrock-runtime suffix marks a separately named platform without any difference in stated Messages API support.